Hoping to preview how much a summary would save, the developer of a newsletter-editing tool sends the same conversation for a size check twice, once with the summarize option and once without. The two numbers are identical.

That is expected. The token counting endpoint disregards the `compaction` parameter, which belongs to on-demand compaction (Messages API beta, header `compact-2026-09-04`, select models). The endpoint remains useful for deciding when to compact: send it the current messages and compare the count with a limit chosen below the model's context window.

One case breaks the pattern. With async tools, a `tool_result` block may have `status: "running"`. If `messages` hold such a block and the token counting request sets `compaction`, the endpoint returns a 400 error, the same one a compaction request would get.